**Does any part of Managed Agents fall under HIPAA separately?**

*I was reading up on Claude Managed Agents. The session viewer only displays data, so I figured it might have a different HIPAA status from the agent runtime. Is that how it works?*

No, the status is the same everywhere. Claude Managed Agents, which is in beta, is not eligible for HIPAA, and that holds for every one of its sub-features. The session viewer, the Claude Console tool for inspecting what an agent did in a session, is covered by the same rule.

At the API level, the endpoints this applies to are:

- `/v1/agents`
- `/v1/sessions`
- `/v1/environments`

Defining agents, running sessions and configuring environments therefore all sit outside HIPAA eligibility, and no sub-feature is carved out as an exception.